**Limiting models in Claude Code cloud sessions**

A model limit written into one group's Claude Code configuration holds for that group's local sessions, but cloud sessions look elsewhere. They take their limit from the catch-all configuration set under **Everyone else**, or from the organization-wide configuration when no catch-all exists, and switching to group-based mode doesn't alter that fallback. An Enterprise organization that sets a catch-all and wants cloud sessions restricted must include `availableModels` in it, since omitting the key removes that list's limit there. Group configurations aren't yet available with HIPAA enabled.